Appointment data at a chain of veterinary clinics lives behind an MCP server on the company's Kubernetes cluster, and Claude Enterprise reaches it through an outbound-only link. A developer adjusting the deployment keeps guessing at option names and redeploying to see what changes.

That link is an MCP tunnel in Claude Enterprise, and the software running in the cluster is the tunnel stack. Its configuration includes proxy settings and chart values, and the MCP tunnels Configuration reference covers both, so the developer can look up each option instead of experimenting.

Chart values are relevant here because Helm is how the stack is deployed on Kubernetes. The stack's own proxy is `mcp-proxy`. At runtime it connects to the clinics' MCP server, using the port and protocol configured in the routes. Helm and the cluster nodes need 443 TCP to `us-docker.pkg.dev`, or to the company's own registry mirror, during install and upgrade.